# Worked example: two Claude API telemetry destinations and one workspace

Suppose an organization has registered two telemetry destinations in the Claude API, called A and B here. A telemetry destination is an OpenTelemetry destination to which the API exports spans. Both A and B cover the same workspace, and B is an `include` destination.

**Which destination gets the workspace's spans?** If A and B are both enabled, both do. The API lets several destinations cover one workspace, and each receives its spans for as long as that destination is enabled. If a caller disables B, A goes on receiving the spans and B does not.

**What is on B's workspace list?** An administrator retrieves B and finds no list in the response. That is expected, because the workspace list of an `include` or `exclude` destination isn't part of the destination object. The administrator lists B's workspaces instead:

```
GET /v1/organizations/telemetry_destinations/{destination_id}/workspaces
```

This endpoint, List Telemetry Destination Workspaces, orders its results newest entry first.

**How does another workspace join B's list?** The administrator calls Add a Telemetry Destination Workspace with B's ID and the ID of the new workspace:

```
POST /v1/organizations/telemetry_destinations/{destination_id}/workspaces/{workspace_id}
```

The call adds that one workspace. When the administrator lists B's workspaces again, the new entry comes before the older ones.